**Two cutoff dates for Claude Sonnet 5.6**

*Newbie question, sorry! I see a "reliable knowledge cutoff" and a "training data cutoff". Are they different for Sonnet 5.6, and are all the current models the same?*

For Claude Sonnet 5.6 both dates are October 2026. The reliable knowledge cutoff is the date through which a model's knowledge is most extensive and reliable, and it is the one used to compare models.

On that measure the current lineup splits in two. Claude Sonnet 5.6 and Claude Opus 5.6 reach October 2026, while Claude Fable 5.2 and Claude Haiku 5.5 reach June 2026, four months earlier. Price is no guide here, since Claude Fable 5.2 is the most expensive of the four and has the earlier date.